A game-server developer notices that his agent downloads a Go networking library from a small vendor's domain without trouble, and then fails at the checksum step. He is about to open network access to the vendor's site.

That is unnecessary in this case. In a Claude Managed Agents (beta) cloud environment with `limited` networking, `proxy.golang.org` returns cached versions of modules from lesser-known hosts, while `sum.golang.org` answers with a 404. When the version is already cached, only the checksum lookup fails. He can skip adding the host to `allowed_hosts`, skip setting `GOPRIVATE`, and have the agent run:

```bash
go env -w GONOSUMDB=go.example.com
```

This stops verification against `sum.golang.org`, so he should use it only if he trusts the host. If the session also sets `GOPRIVATE` for other modules, every `GOPRIVATE` host must be listed in `GONOSUMDB` too.